Fetching an earlier version of a retained object, and listing which versions exist, are things Anthropic can do in a customer-held Enterprise Frontier Safeguards (EFS) bucket on Amazon S3 through a role that cannot write or delete anything. Its listing is limited by prefix:

```hcl
Condition = { StringLike = { "s3:prefix" = ["slab/*", "safeguards-data/slab/*", "media/*", "safeguards-data/media/*", "slab-manifest/*", "safeguards-data/slab-manifest/*"] } }
```

The actions are `s3:GetObject`, `s3:GetObjectVersion`, `s3:ListBucket` and `s3:ListBucketVersions`, plus `kms:Decrypt` confined to S3 by `kms:ViaService`. In the Terraform setup file, this is the `read` role with policy `anthropic-read`.